The retail example in Anthropic's GitHub repository anthropics/commerce-agents lives in `examples/retail` and demonstrates a made-up store called ACME. It runs two agents over one catalog, a storefront agent for shoppers and a merchant portal agent, and it uses only the built-in components. The same example also serves as the backend that the repository's SDK consoles and reference MCP servers load by default.